A genealogy research assistant piles up months of notes about one family tree, so its developer has the Claude API condense older conversation into a summary. He is now hunting for a separate switch that controls how much Claude reasons while writing that summary, and how long it may run.

The request's own fields decide both. The feature is compaction, and it comes in two forms: compaction on demand, through the `compaction` field, and compaction at a token threshold, through a `compact_20260112` edit. In either form, the summary call uses the request's `thinking` setting and runs within the request's `max_tokens`. A request with `{"type": "adaptive"}` therefore gets adaptive thinking on the summary call too. Because `max_tokens` covers thinking and text together, he picks a value with room for the reasoning as well as the summary.